# How to Dictate a Prompt in Claude for iOS or Android

Dictation lets you speak a prompt to Claude on your phone instead of typing it. The steps below apply to both Claude for iOS and Claude for Android.

1. **Open the app and start a new chat** with Claude.
2. **Tap the microphone icon.** It sits on the right side of the chat input field.
3. **Pick a language if this is your first time.** On first use, dictation needs you to select your preferred language. The choice is not permanent, since Settings lets you change it later. Languages other than English are supported in beta.
4. **Say your prompt.**
5. **Tap the arrow icon** to send what you said.

## If you change your mind

You do not have to send everything you dictate. Tapping the "X" icon cancels the prompt without sending it. The decision after speaking comes down to two icons:

| Icon | Result |
|---|---|
| Arrow | The prompt is sent to Claude |
| "X" | The prompt is canceled and not sent |

## What happens next

There is no transcription step for you to trigger. Your words appear automatically in the chat window as text. Claude then responds in text format, so expect to read the answer on screen rather than hear it.